**Q: What Zoom dashboard endpoints exist for meetings, down to individual participants?**

The Dashboards tag of the Zoom Accounts API has these meeting paths, according to the Accounts reference in the Zoom plugin for Claude:

```
GET /metrics/meetings
GET /metrics/meetings/{meetingId}
GET /metrics/meetings/{meetingId}/participants
GET /metrics/meetings/{meetingId}/participants/qos
GET /metrics/meetings/{meetingId}/participants/{participantId}/qos
GET /metrics/meetings/{meetingId}/participants/satisfaction
GET /metrics/meetings/{meetingId}/participants/sharing
```

The first three list meetings, get one meeting's details and list its participants. Under `participants`, `/qos` lists QoS for the meeting's participants, while `/{participantId}/qos` gets the QoS of one participant. The `/satisfaction` path gets post-meeting feedback (operation ID `participantFeedback`), and `/sharing` gets the meeting's sharing/recording details.